Last month the scheduling playbooks of a dance-studio booking app moved from one private GitHub repository to another, and the developer's access token covers only the old one. In Claude Managed Agents (beta), such playbooks load as repository skills, which are folders at `.claude/skills/<skill-name>/SKILL.md` scanned when a session starts. For a private repository, the `authorization_token` on the `github_repository` resource must have access to that repository. It is the same personal access token flow used for any repository mount.

He supplies a token that can reach the new repository in the Python `resources` entry passed to `client.beta.sessions.create`:

```python
{
    "type": "github_repository",
    "url": "https://github.com/org/studio-playbooks",
    "authorization_token": "ghp_your_github_token",
}
```

Java and PHP name the field `authorizationToken`, while C# and Go use `AuthorizationToken`. The mount works in cloud sandboxes, and the skills load with no review step, so the repository should be trusted.